**Pass@k**

Pass@k is a metric for evaluating the retrieval step of a Retrieval Augmented Generation (RAG) system. Every evaluation query has a "golden" chunk or document associated with it. For each query, Pass@k checks whether that golden item was present in the first k documents retrieved. Pass@10, for example, looks at the first 10 results. The Claude Cookbook's contextual retrieval guide uses this metric to evaluate performance.